**`value(...)`, `filename(...)` and `contentType(...)` on the `MultipartField` builder**

On the Anthropic Java SDK's `MultipartField.<InputStream>` builder, `value(...)` receives the stream to upload, `filename(...)` names the file and `contentType(...)` states its type. The stream need not come from disk. A URL stream works, and so do in-memory bytes wrapped in a `ByteArrayInputStream`. Either field goes into `FileUploadParams.builder().file(...)` and then to `client.files().upload(params)`.

```java
MultipartField<InputStream> fromUrl = MultipartField.<InputStream>builder()
    .value(URI.create("https://example.com/path/to/file").toURL().openStream())
    .filename("document.pdf")
    .contentType("application/pdf")
    .build();

MultipartField<InputStream> fromBytes = MultipartField.<InputStream>builder()
    .value(new ByteArrayInputStream("content".getBytes()))
    .filename("document.txt")
    .contentType("text/plain")
    .build();
```